Six steps carry a financial model from new information to finished deliverables. The first is Identify What Changed and the second is Plug New Data. Revise Forward Estimates comes third, followed by Valuation Impact in fourth place. The fifth step is Summary & Action, and the sixth and last is Output. This sequence is the workflow of model-update, a skill in Anthropic's GitHub repository anthropics/financial-services.